**Q: I registered a tool with the Anthropic Rust SDK. How do I keep the exchange going until Claude gives a final answer?**

**A:** Loop while the reply's `stop_reason` says Claude wants a tool. On each pass, go through `reply.tool_uses()`, turn each call's input into your Rust type with `call.parse_input()?`, and wrap your answer with `call.result(...)`. Then append two messages to the params, Claude's reply followed by a user message holding the results, and send the request again. Here `GetWeather` is the struct that the tool was defined from:

```rust
let mut reply = client.messages().create(&params).await?;
while reply.stop_reason == Some(StopReason::ToolUse) {
    let results = reply
        .tool_uses()
        .map(|call| {
            let GetWeather { city } = call.parse_input()?;
            Ok(call.result(format!("It's sunny in {city}")))
        })
        .collect::<anthropic::Result<Vec<_>>>()?;
    params = params
        .add_message(reply)
        .add_message(MessageParam::user(results));
    reply = client.messages().create(&params).await?;
}
println!("{}", reply.text());
```

Declare `params` as `mut`. The SDK is in beta.